`compaction={"type": "summarize"}` is the parameter of compaction on demand, a beta that summarizes a Claude conversation. Through InvokeModel on Amazon Bedrock's `bedrock-runtime` endpoint, it is sent along with its beta name. In the Anthropic Python SDK, the pair appears among the arguments of `client.beta.messages.create`:

```python
betas=["compact-2026-09-04"],
compaction={"type": "summarize"},
```

Other betas follow the same pattern: replace the compaction beta name and the compaction parameter with the name and parameter of the beta you want.